The Individual Contributor License Agreement (CLA) v2.2 is the contributor agreement for claude-tag-plugins, the GitHub repository of plugins that connect the @claude agent to common SaaS services. It describes the project as owned and managed by Anthropic, PBC. Anthropic must hold a signed CLA on file from each Contributor, showing agreement with the license terms. The stated reason is to clarify the intellectual property license granted with Contributions from any person or entity.